Random points that evolve through relaxation algorithms, their cells pushing apart until equilibrium, show how random processes can crystallize into ordered structures. The technique behind this is Voronoi tessellation or randomized circle packing, and distance from center, neighbor count or cell size determines the color. Anthropic's algorithmic-art skill, which guides Claude in making p5.js generative art, gives this example philosophy the name "Stochastic Crystallization".